Ngozi administers Claude for a game studio. An Owner there has prepared a cloud setup with the tools the rendering group needs, and Ngozi is asked how to make that group's Claude Tag channel actually use it.

A Claude Tag channel can be directed to a cloud environment, the configuration a cloud session runs in, by either of two methods.

The first is the organization's default environment. At claude.ai/admin-settings/claude-code, an Owner sets a shared environment or a self-hosted environment as the default. Shared environments are the ones an Owner offers to all members on Team and Enterprise plans. This default also fills the environment selection for members who haven't picked one in the Desktop app, mobile app, or claude.ai/code.

The second is pinning an environment to the channel in the Claude Tag admin settings. Because Ngozi's request concerns one channel, pinning matches it.